**Can I add a tool mid-conversation that I never declared up front?**

*My understanding was that Claude's mid-conversation tool changes beta only surfaces tools already listed in `tools[]`.*

That limit applies to additions by reference. Under the beta header `inline-tools-2026-09-15`, a `tool_addition` block can carry a full tool definition in place of a `tool_reference`, which only names a declared tool. The block's `tool` then has the shape `{"type": "tool_definition", "definition": {...}}`.

This header covers both additions and removals on the Claude API, Claude Platform on AWS, Claude Models on Google Cloud (Anthropic managed) and Microsoft Foundry. Bedrock Mantle and Vertex offer only the reference-based `mid-conversation-tool-changes-2026-07-01`. During the beta, the computer use and browser use tools can't be defined inline, so declare them in `tools` and add them by reference.